**Arguments of `resources().update(...)` in the Java SDK**

`client.beta().sessions().resources().update(...)` is called with two arguments when changing a GitHub repository mounted on a beta Claude Managed Agents session. The first is the repository's resource ID. The second is a `ResourceUpdateParams` object, and the session ID is placed inside it with `.sessionId(...)`. That class is imported from `com.anthropic.models.beta.sessions.resources`.

```java
import com.anthropic.models.beta.sessions.resources.ResourceUpdateParams;

client.beta().sessions().resources().update(
    repoResourceId, // resource ID comes first
    ResourceUpdateParams.builder()
        .sessionId(session.id()) // session ID lives in the params
        .authorizationToken("ghp_your_new_github_token")
        .build());
```